Every Claude call in an architecture firm portal is being moved to a 5.x model. The vendor serves those firms through the Claude API, and one of them wants the vendor's team to review what safety monitoring finds. Which upgrade targets keep that possible?

Enterprise Frontier Safeguards (EFS) is the match: eligible customers use supported models, with safety data in a bucket held by the vendor or the customer. For customer traffic on the Claude API and Claude Models on Google Cloud (Anthropic managed), EFS is in beta on the Messages API with ten 5.x models:

- Claude Fable 5.2, 5.1 and 5
- Claude Opus 5.6, 5.5 and 5
- Claude Sonnet 5.6, 5.5 and 5
- Claude Haiku 5.5

Any of these works as a target on those two platforms. Haiku has only one 5.x entry. The vendor needs approval from Anthropic to offer EFS.